Cloud resources and their cost drivers can be mapped from infrastructure-as-code such as Terraform for FinOps staff. Security findings can be linked to the exact line, so the fix is unambiguous. A privacy review can use a map of where the code collects, stores and logs personal data, and legal staff can get each third-party dependency's license listed with copyleft flagged. Anthropic offered these four ideas on June 18, 2026 as pages to request from Claude Code, which builds them as artifacts, its live and shareable web pages.